### `numLines` and `numMatches` in `Grep` output (Python Agent SDK)

`numLines` and `numMatches` are optional integers returned by `Grep`, the Python Agent SDK's regular-expression search tool, and each belongs to one output mode. `numLines` is present in content mode and gives the number of lines in the output's `content` key. `numMatches` is present in count mode and gives the total number of matching lines. There is one exception: when the `multiline` input is True and the pattern can match a line break, `numMatches` is the total number of matches.

```python
# Excerpt of the Grep output
{
    "numLines": int | None,    # content mode
    "numMatches": int | None,  # count mode
}
```